After adding bonding to his Raspberry Pi project, Ravi, a sysadmin who tinkers in the evenings, wants his device to tell the Claude desktop app that the connection is now encrypted. He can't see where that information belongs.

It goes in the status ack. In the Hardware Buddy BLE protocol (REFERENCE.md, anthropics/claude-desktop-buddy), the desktop polls `{"cmd":"status"}` every couple of seconds to fill the Hardware Buddy window's stats panel, and the device replies with a `data` object. Once the BLE link is encrypted, the device includes `"sec": true` there:

```json
{
  "ack": "status",
  "ok": true,
  "data": {
    "name": "Clawd",
    "sec": true
  }
}
```

The timing matters: `true` belongs in the reply once the link is encrypted. A device that doesn't bond sends `false` for `sec` or omits the field. The desktop app supports both kinds of device, encrypted and unencrypted.